**Q: I uninstalled a Claude Code plugin from one project and `--json` said `keptData: false`. I still use it in another project. Were my secrets wiped?**

They weren't. While a plugin is still installed at another scope or in another project, uninstalling one copy leaves its stored options, its secrets and its data directory, `~/.claude/plugins/data/<id>/`, in place.

The field is easy to misread. `claude plugin uninstall --json` reports `keptData: false` in two different situations: when Claude Code deletes the directory, and when the directory survives solely because another installation exists. That value alone therefore doesn't tell you whether the directory is gone.